**Got a 700 MB file. Will Claude's upload endpoint take it? And is the storage quota per key or what?**

A 700 MB file is too big. The Claude Files API, which stores files so that Messages API requests can reference them by `file_id`, caps each upload at 500 MB. Total storage is a separate limit of 1 TB, and it applies per organization.

Keep in mind how long files stay. An uploaded file persists until someone deletes it or, if it was given an optional expiry at upload, until that expiry arrives. A file uploaded without an expiry simply remains in storage until it is deleted. In the Python SDK, `client.files.delete()` removes a file by its ID, and `expires_in_seconds` on `client.files.upload()` sets the expiry.